**Cutting short a deferred shutdown of a Claude Code runner**

To make a waiting Claude Code self-hosted runner begin its drain now, send it a second signal while it is still in its `n` minutes or in the post-release grace after them. Be careful with further signals, because one that arrives during a drain force-exits the runner. No extra signal is needed if the sessions leave on their own: the runner exits with code 0 the moment it holds none, at any stage. All of this describes runners started with `--defer-shutdown-max-min <n>` on Claude Code v2.1.238 or later, in self-hosted environments (public beta, Team and Enterprise plans).